**Preflight checklist, please: when is self-serve linking of a cloud account to Anthropic the wrong first move?**

Four situations call for a conversation with your Anthropic account team before you link an AWS account, Google Cloud project or Azure subscription in the Verification Portal:

1. The account already has zero data retention (ZDR) or a data retention exemption.
2. Your company offers ZDR to its end customers.
3. Another of your Anthropic organizations uses the account.
4. The account is an AWS GovCloud (US) account, or the standard account associated with one.

Any single match is enough. Run the check before you link, because you can't unlink a linked cloud account yourself.